The Create Agent endpoint of the Claude API's Managed Agents beta answers a successful `POST /v1/agents` with status 200 and an agent object. The object has `"type": "agent"`, an `id`, `created_at` and `updated_at` timestamps, an `archived_at` of `null` and a `version` of 1. The version starts at 1 and increments when the agent is modified. These fields are excerpted from a sample response:

```json
{
  "id": "agent_011CZkYpogX7uDKUyvBTophP",
  "archived_at": null,
  "created_at": "2026-03-15T10:00:00Z",
  "type": "agent",
  "updated_at": "2026-03-15T10:00:00Z",
  "version": 1
}
```